**A teammate runs tools mid-stream. Is that a bug?**

*Reviewer:* Our Claude API streaming loop starts a search tool before the response is finished. I was taught to check the stop reason first.

*Answer:* Checking the stop reason before running a tool is the normal rule, and this is a deliberate exception to it, limited to independent, read-only tools. Each streamed tool call ends with its own `content_block_stop` event, so such a tool can start at that point. Verify two guards in the review. The parsed input has to be validated against the tool's schema before the tool starts, and the result has to be discarded if the response ends with any stop reason other than `tool_use`. A tool that writes data should wait for the stop reason.